**Does the Console transcript for a Managed Agents session only show the chat text? I figured I'd need my own logging for tool inputs.**

It shows much more than chat text. In the Claude Console's session viewer for Claude Managed Agents (beta), the transcript organizes the conversation by model request. It includes thinking, tool calls together with their inputs and results, and message text while it streams in. So the arguments of a tool call and what came back are already visible there. You can also filter the events to narrow things down, then copy them or download them as JSON.